Key Strategic Initiatives, Important Decisions, Company Performance, Team Updates, and Action Items for Leadership are the five headings that one example action in the email-agent demo of `anthropics/claude-agent-sdk-demos` asks the AI to fill. Below that list, the prompt carries the emails themselves, newest first according to `received_at`. Each one appears under a heading built as `## Week ${emails.length - idx} (${date})`, followed by its subject and body, and `"\n\n---\n\n"` separates the blocks. The TypeScript template that assembles this prompt for a one-click chat action is `summarize_ceo_weekly_updates`.